# Pre-release checklist for cached prompts in the Claude Messages API

Run through these checks before shipping a request that uses explicit prompt caching, where `cache_control` is set on individual content blocks. Each marked block is called a breakpoint.

1. **Is the static material first?** Tool definitions, system instructions, context and examples belong at the beginning of the prompt, with `cache_control` marking where the reusable content ends.
2. **Does the plan follow the cache order?** Prefixes are created from `tools`, then `system`, then `messages`, and every level builds on the levels before it. Read the request in that sequence when deciding what comes before a breakpoint.
3. **Is the marked prefix identical across requests?** List the requests that should share a cache, then find the last block up to which they all match. The breakpoint goes there. If the prompt ends in a varying suffix, such as a timestamp, per-request context or the incoming message, mark the end of the static prefix and leave the varying block unmarked.
4. **Is the breakpoint count 4 or fewer?** Four is the limit. Extra breakpoints serve three purposes: separating parts that change at different rates (tools rarely change, while context might update daily), controlling exactly what is cached, and preserving hits in fast-growing conversations. If automatic caching (a top-level `cache_control` field) is also on, it occupies one of the four slots.
5. **Can one turn add 20 or more blocks?** The system searches backward through at most 20 positions per breakpoint, and it finds only entries that earlier requests wrote. A jump of that size leaves the last write outside the window. Include a second breakpoint nearer that position from the start, so that an entry exists there before it's needed.